Copying upgrade commands unchanged goes wrong when a Claude Enterprise MCP tunnel was installed under a different install name, because every step and command needs that name in place of the default, `mcp-tunnel`. Other defaults also apply unless a step overrides them. Helm commands read `values.yaml`, and the deployment directory of the install is where Docker Compose commands are run. Kustomize, other `kubectl apply` setups and Argo CD use the Helm instructions wherever the tool lacks its own.